A `document` content block with a base64 source is how a PDF is passed to `client.messages.count_tokens` in the Anthropic Python SDK. Set `media_type` to `application/pdf`, put the encoded file in `data`, and add a `text` block for the instruction. The `url` and `file` source types are not supported by token counting.

```python
import base64
import anthropic

client = anthropic.Anthropic()

with open("/path/to/document.pdf", "rb") as pdf_file:
    pdf_base64 = base64.standard_b64encode(pdf_file.read()).decode("utf-8")

response = client.messages.count_tokens(
    model="claude-opus-5-6",
    messages=[
        {
            "role": "user",
            "content": [
                {
                    "type": "document",
                    "source": {
                        "type": "base64",
                        "media_type": "application/pdf",
                        "data": pdf_base64,
                    },
                },
                {"type": "text", "text": "Please summarize this document."},
            ],
        }
    ],
)

print(response.json())
```

The response holds the estimated `input_tokens` for the request on Claude Opus 5.6.